`webinar:write` is the Zoom classic OAuth scope described as "View and manage your webinars", and `webinar:write:admin` is the one described as "View and manage all user Webinars". In the classic scopes reference of the partner-built Zoom plugin (Anthropic's knowledge-work-plugins repository), both carry the same 30 associated APIs. Even though each description begins with "View", no Get or List API appears among the 30.